Emails about Claude's saved logins, the website credentials Claude uses to sign in for you, are sent by Anthropic on four events: a passkey is set up for your logins, a login is set to "Always allow," a login is removed, or you select "Start over" after losing your passkey, which deletes the logins it locked. Two recurring emails also go out: about once a month for each device that uses a login, and up to once a day when a scheduled task signs in. Saved logins are in beta, rolling out gradually on Pro, Max, and Ultra plans in the US.